**The VM that will run our self-hosted Claude Managed Agents server already has a cloud identity attached. Do I still have to write a key into the YAML config?**

No, and you shouldn't put a key there in any setup. The server splits its inputs in two. Ordinary settings come from a single YAML file: `compose.config.yaml` on Docker Compose, or the `server.config` Helm value on Kubernetes. Credentials never belong in that file.

A credential reaches the server by one of two routes: an environment variable, or the identity that your cloud attaches to the host, which is the case you describe. If you use a variable on Docker Compose, note that the container receives only the names in the `environment:` list of the `cma-server` service in `docker-compose.yml`.